# True or False: A Self-Check for Claude Platform Administrators

**1. The June 26, 2026 rate limit change on the Claude API required organizations to apply for a new tier.**
False. No action was required. Anthropic raised rate limits across the Claude API and consolidated the usage tiers into three, named Start, Build, and Scale.

**2. Some organizations lost capacity in that consolidation.**
False. No organization received lower limits than before, and most moved to a higher tier. An administrator could view the tier and current limits in the Claude Console at platform.claude.com/settings/limits.

**3. After the change, Claude Haiku and Claude Sonnet rate limits matched Claude Opus.**
True. The match applied at every usage tier.

**4. The MCP tunnels management API moved onto the Admin API on June 22, 2026.**
False. It moved the other way, from `/v1/organizations/tunnels` on the Admin API to `/v1/tunnels` on the Claude API. MCP tunnels were a research preview.

**5. Scripts calling the old tunnels path lost it on the day of the move.**
False. The previous surface remained available during a migration window.

**6. The new tunnels surface came with its own beta header and scope.**
True. It used the `anthropic-beta: mcp-tunnels-2026-06-22` header and the WIF scope `workspace:manage_tunnels`.

**7. The July 1, 2026 restoration of access covered Claude Fable 5 only.**
False. Anthropic restored access to two models on that date, Claude Fable 5 and Claude Mythos 5, and published a statement at anthropic.com/news/redeploying-fable-5.